Google Cloud (Anthropic managed) exposes the Claude Models API's Get a Model endpoint at `claude.googleapis.com`. The project and the workspace ID are both part of the URL path, with `locations/global` between them and `invoke/v1/models/$MODEL_ID` at the end. Authentication uses a bearer token printed by gcloud.

```bash
curl https://claude.googleapis.com/v1/projects/$ANTHROPIC_GOOGLE_CLOUD_PROJECT/locations/global/workspaces/$ANTHROPIC_GOOGLE_CLOUD_WORKSPACE_ID/invoke/v1/models/$MODEL_ID \
    -H 'anthropic-version: 2026-10-21' \
    -H "Authorization: Bearer $(gcloud auth application-default print-access-token)"
```